**Questions and answers: ad copy in Google Ads and Meta Ads Skills by PaidSync.ai**

*What is this plugin, and where is it listed?*
Google Ads and Meta Ads Skills by PaidSync.ai appears in the Claude marketplace at claude.com/marketplace/plugins/paidsync-ads-skills. Its listing presents it as a set of free ads skills for auditing, fixing and building in Google Ads, Meta Ads, LinkedIn, GA4 (Google Analytics 4) and Tag Manager.

*Which skill deals with ad copy?*
That is the job of `ad-copy-writer`, which both reviews existing ad copy and writes new copy. The text it produces is meant to fit each platform's limits.

*What does that skill base its copy on?*
The listing names two things: what already wins in the account, and what people actually search.

*Which ad formats does it handle?*
Responsive search ads for Google and Microsoft are among them, and so are Meta ads.

*Is ad copy the only subject the plugin addresses?*
No, ad copy is one item in a longer list. The listing says the plugin also covers wasted spend, budget pacing, account audits, and search terms and negatives. It further names conversion tracking, call and offline conversions and cookie consent loss, along with location campaigns, a full Search campaign build and agency weekly checks.

*Do the skills need a live connection?*
They do not. They can run from the user's exports, with live work through the bundled PaidSync connector as the alternative, and the listing says approval is requested from the user before any change.